**Q: I already know the dpa-review skill screens for GLBA, HIPAA, FERPA and COPPA. What other federal regimes are on its list?**

The dpa-review skill, from the privacy-legal plugin in Anthropic's claude-for-legal repository, adds a catch-all question about any other sectoral federal regime that the processing under a Data Processing Agreement might touch. It names six, each tied to a kind of data, business or conduct:

- VPPA for video-viewing records
- CPNI for carrier data
- DPPA for DMV records
- TCPA / Shaken-Stir for call/SMS
- GLBA Reg S-P for broker-dealers
- §5 of the FTC Act for unfair or deceptive practices around sensitive data

The skill has Claude ask about these regimes, together with the four main ones, before the term-by-term review.